The default workspace of your OAuth app is where requests run when they use a customer's access token from Claude Platform Linked billing (beta). You choose this workspace by setting it as the app's default. Archiving it has a wide effect: every token in that workspace is revoked. Account for that revocation before you archive the workspace or move the app to another one.